**Q: Can I treat 4,500 and 6,600 as exact when I reconcile costs for computer use and browser use on the Claude API?**

Treat them as approximations. About 4,500 input tokens for `computer_toolset_20260801` and about 6,600 for `browser_toolset_20260801` describe default members only, and the count shifts with the model (Claude Sonnet 5 runs slightly higher than the other supported models) and with the members you enable or disable.

Two tools give you better numbers. Before sending a request, the token counting endpoint provides an estimate. After the request completes, the `usage` object in the response holds the exact count. For reconciliation, rely on `usage`.